Looking for savings, the maintainer of a release-notes generator lowers the response length limit on each Claude API request, expecting Claude to write tighter notes. The notes come back just as wordy, except that the longer ones now end halfway through a sentence.

That limit is the `max_tokens` parameter, and the model never sees its value, so it cannot plan a shorter answer around it. When output reaches the cap, the API cuts the response off mid-thought and reports `stop_reason: "max_tokens"`. The parameter is a backstop, and it does not work as a cost-tuning knob.

The maintainer should restore a generous cap and control length elsewhere. Visible text gets shorter when the prompt specifies the exact output shape, ideally with an example, and reasoning gets shorter through the effort parameter.